**Q: Any reported numbers on how much time Claude saves nonprofits on data analysis?**

A nonprofit quoted on Anthropic's Claude for Nonprofits page offers one comparison: it said Claude gives it in half an hour what once took an analyst ten days. The organization described the work as "finding the needles in our haystack of data," and its example was identifying where women are having to cross borders to access care. These insights, it said, reveal unmet need and help it bring high-quality care closer to the women who need it most. The figures are that organization's own report of its experience.